**How to look up a Zoom SCIM2 endpoint with the Zoom Plugin**

These steps use the Zoom Plugin, the Claude plugin for Zoom integrations in Anthropic's knowledge-work-plugins GitHub repository, to settle the details of a Zoom SCIM2 API call before any code is written.

1. **Open the inventory.** Go to `partner-built/zoom-plugin/skills/rest-api/references/scim2.md`. Its methods and paths are generated from the `paths` object of the official Zoom API Hub OpenAPI document for SCIM2, which the file mirrors. Endpoint discovery is the job that it was written for.

2. **Build the address.** Put the base URL, `https://api.zoom.us`, in front of the path that you found. Listing users, for example, becomes:

```
GET https://api.zoom.us/scim2/Users
```

3. **Go upstream when you want Zoom's own document.** The canonical OpenAPI JSON is at https://developers.zoom.us/api-hub/scim2/methods/endpoints.json.

4. **Confirm the scopes.** The reference notes that scope names are defined for each operation and frequently use granular names. Open the Zoom API Hub page for the specific operation and read the exact scopes there before implementation. For authentication details, the reference links to `authentication.md` in the same folder.

5. **Turn to the examples for orchestration only.** The rest-api skill's `examples/` directory shows orchestration patterns. It is not the canonical source of path names, so take the paths themselves from the inventory.